A platform team keeps its Claude plugin catalog as many small files, one for each plugin, instead of having contributors edit a single long list. The team lead asks whether automated validation can understand that layout.

It can, through the `entries-dir` input of the `validate-plugins` action in anthropics/claude-plugins-community. Repos that store one marketplace entry per file, such as `.claude-plugin/plugins/<name>.json`, point the input at that directory:

```yaml
        with:
          marketplace-path: .claude-plugin/marketplace.json
          entries-dir: .claude-plugin/plugins
```

The input is empty by default. Setting it enables two of the action's invariants, the policy rules applied in step 11. I6 requires that `plugins/<x>.json` has a `.name` equal to `x`, so the filename matches the entry. I7 requires that a PR does not edit the assembled `marketplace.json` directly.